**When Opus writes the prompt for sub-agents, does it only say what to look for, or does it control the layout of their answers too?**

It can cover layout as well. In the Claude Cookbook recipe "Using Haiku as a sub-agent" (March 13, 2024), the sample prompt that Claude Opus 5.5 generated for the Claude Haiku 5.5 extraction calls ended with an output format. It asked for headings that match the prompt's own sections and for numerical tables with the columns Metric | Current Quarter | Prior-Year Quarter | $ Change | % Change. Figures had to stay exactly as reported, with units and period labels. The prompt also requested page or section references where possible, and a closing 3–5 sentence summary of the quarter's main net sales drivers based only on the document.